Cucumber Studio MCP, a Model Context Protocol server for Cucumber Studio's testing platform, names four features in its listing on the Claude plugin marketplace: project management, scenario browsing, access to reusable test steps, and test execution monitoring. The same listing says that these come "with comprehensive error handling and type safety".